**What does `runs without the session's cost` mean? Our status line prints the session cost and it went blank for one user.**

Claude Desktop on third-party (3P) couldn't read its usage ledger, the local record of cost estimates, so it ran your status line program with no `cost` in the input. The `sessionStatusLine` entry in `main.log` gives the cause. Normally the input can carry `cost.total_cost_usd`, the session's estimated cost in US dollars, while `inferenceModelPricingEnabled` is on and the session has an estimate. A script that prints nothing when `cost` is missing shows no line, and it shouldn't display $0 in that situation. Should `cost` return after a later turn ends or the app regains focus, there is nothing to fix.